Someone at a meal-kit delivery startup added a convenient recovery path. When the log checker cannot connect its saved signed statement to the current log, it prints "bad input", throws the saved copy away and starts fresh. The job has been green ever since.

This path discards the very signal the Access Transparency transparency log (beta) exists to give. The saved statement is a checkpoint, and keeping one lets a verifier notice that a covered entry was removed or rewritten. The checker asks for proof through the Compliance API at `GET /v1/compliance/transparency_log/consistency?from={size}`, using the kept checkpoint's tree size.

If the log can no longer prove that it extends a checkpoint it once signed for your organization, the result is a verification failure. It must not be filed as a usage error. The job should report failure and retain the saved checkpoint, because the API never serves historical ones.